The `daily-brief/` quickstart for Claude Managed Agents, which posts a weekday morning Slack brief from Slack channels and GitHub pull requests, has run steps written to fail well when nobody is watching. It keeps a bookmark per source instead of reading "the last 24 hours", and a ledger guards against repeats. Any source that could not be read is reported as unreadable rather than as a quiet day. The agent re-reads a read-only preferences store on every run, and the Slack token is a vault credential that the sandbox never sees.